Amazon Bedrock offers Claude Managed Agents memory stores in beta, with two differences from the Claude API. First, memory store requests carry the `managed-agents-2026-04-01` beta header, and `agent-memory-2026-07-22` should not be sent. Second, the agent reaches a store, which is a collection of text documents kept across sessions, through memory tools run by the service instead of a directory mounted in the sandbox. Follow AWS's documentation to set it up.